**Q: How do the example auth tests in Anthropic's scaling guide avoid hitting a real database or sending real email?**

They use mocks and patches. In the sample tests from Anthropic's guide "Scaling agentic coding across your organization", a pytest fixture builds the system with a mock database connection:

```python
@pytest.fixture
def auth_system(self):
    return AuthSystem(secret_key="test_secret", db_connection=Mock())
```

Tests then stub database methods and internal methods with `patch.object(..., return_value=...)`. The password reset request test also patches the email sender and confirms that it was called once:

```python
with patch.object(auth_system.db, 'get_user_by_email', return_value=mock_user):
    with patch.object(auth_system, '_send_reset_email') as mock_send:
        result = auth_system.request_password_reset("user@example.com")
        assert result['success'] == True
        mock_send.assert_called_once()
```

Here `mock_user` is a `Mock()` with an `id` and `email` set on it. Expected errors are checked with `pytest.raises(...)`, as in `pytest.raises(ValidationError)` for bad registration input.